Two colleagues at a landscaping firm are each working on a skill with Claude. One is creating a planting-schedule skill from nothing. The other brought in an existing estimate-writing skill to improve. Both ask what their new results will be measured against.

The answer differs, according to the skill-creator skill in Anthropic's claude-plugins-official repository. Each round of its iteration loop includes baseline runs, which serve as the comparison point. For a newly created skill, the baseline is always `without_skill`, meaning the task is run with no skill at all, and that stays the same across iterations.

For an existing skill being improved, no fixed rule applies. Claude uses its judgment about which baseline makes sense, choosing between the original version the user came in with and the previous iteration. The first colleague always compares against no skill, and the second may see either.